A university writing tutor named Tomasz keeps hearing students say they are "good at AI" because they get answers fast. He wants a clear standard to put on a handout, one that covers more than speed.

The Claude Academy course AI Fluency for Students supplies a definition he can quote. It defines AI Fluency as using AI effectively, efficiently, ethically, and safely. All four qualities belong to the definition, so being quick with AI covers at most one part of it.

Tomasz can list the four words on his handout and attribute them to the course. Students who want more can watch the video in the course's first lesson, "Welcome to AI Fluency for students," which introduces this concept along with the rest of the course.